The validate-plugins action from `anthropics/claude-plugins-community` is correctly consumed through a `uses:` line that ends in a full commit SHA. Its `RELEASING.md` contrasts that form with references ending in `@main` or `@v1`, which it marks as wrong and not to be shipped:

```yaml
# Correct
- uses: anthropics/claude-plugins-community/.github/actions/validate-plugins@2b3c4d5e6f7a8b9c0d1e2f3a4b5c6d7e8f9a0b1c

# Wrong — do not ship this
- uses: anthropics/claude-plugins-community/.github/actions/validate-plugins@main
- uses: anthropics/claude-plugins-community/.github/actions/validate-plugins@v1
```